**Downgrading a cached conversation to the 5-minute duration**

Dropping from the 1-hour to the 5-minute prompt cache duration in the middle of a conversation costs no rewrite on the Claude API. In Anthropic's test on October 21, 2026, covering Claude Fable 5.1, Claude Opus 5.5, Claude Sonnet 5.5 and Claude Haiku 5.5, the 5-minute request read the full cached conversation and wrote just the turn it added, 12 times out of 12. The opposite change, from 5 minutes up to 1 hour, did rewrite the whole prompt.